# Case study: an MDM pilot of Claude Desktop on 3P moves to the Enterprise Admin Console

A company piloted Claude Desktop on 3P, the desktop app on a third-party inference provider, using an MDM profile. For the full move off Claude Enterprise, it chose the web-based Enterprise Admin Console to deliver settings.

**Pilot data.** The pilot computers held local work from the earlier configuration. Automatic import of earlier third-party sessions exists for this situation. It runs a single time on each computer, in the background, and brings over local data such as sessions, projects, and memory. Console organizations have it on by default, at Capabilities > Claude.ai data import > Automatically import earlier third-party sessions. Outside the console, it would have required both a configured organization ID and an admin setting `automatic3pImport`. IT updated the pilot devices to 5.11492.0 or later before users signed in, because earlier releases migrate fewer items.

**claude.ai history.** The automatic import doesn't cover it, so pilot users still ran the import wizard. Admins opened Claude.ai data import one group at a time through the console's permission policies. For an employee in two groups, only the highest-ranked policy that set the option applied.

**Sign-in.** Under the console, users entered their work email, restarted the app, and then signed in to the provider. Per-user sign-in happens inside the app through AWS IAM Identity Center, Google or Workforce Identity, or Microsoft Entra ID. Users were told to expect a new screen and occasional repeat sign-ins.

**Firewall.** Once imports ended, the console still required claude.ai, hcaptcha.com, *.hcaptcha.com, and api.anthropic.com, but not storage.googleapis.com. An MDM or bootstrap server deployment should check the Telemetry and egress documentation first, since auto-updates and other features can use claude.ai and api.anthropic.com.